**`coordinator` type: resend the full block**

`coordinator` is a type of `multiagent` block on a Claude Managed Agents (beta) agent. An update to a block of this type doesn't preserve what you omit: each setting missing from the request takes its default. To give the advisor (the second model that the agent consults) a new model, retrieve the agent, take its `multiagent` block exactly as returned, change the advisor's model inside it, and send the entire block in the update. The shorter form of `type` plus `advisor` is meant for `multiagent_20261001` blocks only.